A freelancer delivers a meeting-capture tool to two clients. He is not sure both clients' apps are allowed to record, and he wants the tool to attempt it only when it can actually succeed.

The Zoom plugin's guide to the Windows Meeting SDK (partner-built, in Anthropic's knowledge-work-plugins repository) offers a "check availability before use" pattern with two tests. First confirm that the controller pointer is non-null, meaning the controller exists. Then confirm that the feature itself is available. For raw recording on `IMeetingRecordingController`, that means calling `StartRawRecording()` only if `CanStartRawRecording()` returns `SDKERR_SUCCESS`:

```cpp
IMeetingRecordingController* ctrl = meetingService->GetMeetingRecordingController();
if (ctrl) {  // Controller exists
    SDKError canUse = ctrl->CanStartRawRecording();
    if (canUse == SDKERR_SUCCESS) {  // Feature available
        ctrl->StartRawRecording();
    }
}
```

The second test matters because, as the guide explains, feature availability varies by SDK app type and some features require specific permissions.